# Worked example: ranking two items with the tech-debt priority formula

The `tech-debt` skill in Anthropic's Engineering plugin (GitHub repository anthropics/knowledge-work-plugins) ranks technical debt by scoring every item from 1 to 5 on three factors:

- **Impact** asks how much the item slows the team down.
- **Risk** asks what happens if the item isn't fixed.
- **Effort** asks how hard the fix is. This factor is inverted, so lower effort means higher priority.

The three scores are combined like this:

```
Priority = (Impact + Risk) x (6 - Effort)
```

The scores below are hypothetical, chosen only to show the arithmetic.

**Item A: a monolith that should be split.** The skill files this under architecture debt, alongside the wrong data store, and names scaling limits as that category's risk. Suppose the team scores it Impact 5, Risk 4 and Effort 5.

```
Priority = (5 + 4) x (6 - 5) = 9
```

**Item B: outdated libraries.** These belong to dependency debt, a category that also includes unmaintained dependencies and whose risk is security vulnerabilities. Suppose the scores are Impact 2, Risk 4 and Effort 2.

```
Priority = (2 + 4) x (6 - 2) = 24
```

Item B ranks above Item A, even though the monolith has the higher sum of Impact and Risk (9 against 6). The inversion of Effort explains the result. Subtracting Effort from 6 gives the hardest fixes a multiplier of 1 and the easiest a multiplier of 5. With all three factors limited to 1-5, the formula's lowest possible result is 2 and its highest is 50.